Attendees of Beatriz's webinars for home bakers sometimes get the same follow-up message twice, because Zoom resent a notification and her server acted on both copies. Her developer needs a way to recognise repeats.

The Zoom plugin's webhook server example (anthropics/knowledge-work-plugins) handles retried webhooks by building a unique event ID from the event name, the `event_ts` timestamp and the payload object's `id`, with an empty string when there is none. Processed IDs are tracked in an in-memory `Set`. A duplicate is skipped but still answered with status 200, a success code that Zoom does not retry.

```javascript
const processedEvents = new Set();

// inside the POST /webhook handler
const { event, event_ts, payload } = req.body;
const eventId = `${event}-${event_ts}-${payload.object?.id || ''}`;

if (processedEvents.has(eventId)) {
  console.log(`Duplicate event: ${eventId}`);
  return res.status(200).send();  // Still return 200
}

processedEvents.add(eventId);
```